User message prompting encourages parallel tool use in the Claude API, meaning several tool calls in one response, through the wording of a specific message. A request that mentions its tasks one after the other is rephrased so that they are asked for together:

```text
Instead of:
"What's the weather in Paris? Also check London."

Use:
"Check the weather in Paris and London simultaneously."
```

The message can also ask for parallel tool calls by name.